HIPAA readiness, when enabled on an organization, rules that organization out of Claude Managed Agents (beta) with cloud or self-hosted sandboxes. A sandbox is where agent sessions run, either managed by Anthropic in the cloud or hosted on your own infrastructure, and the restriction covers both kinds. For an organization without HIPAA readiness enabled, either sandbox type is usable with no application to join the beta, provided it has valid credentials and sends a beta header on each Managed Agents request.